**Q: Hi! First Claude app here. A tester typed "how much cough syrup for my kid?" and Claude Opus 5.6 came back asking questions instead of answering. Did I break something when I pasted in the medication dosing block?**

Nothing is broken. That block, Anthropic's `<medical_guidance>` system prompt text, tells Claude to ask for both the child's age and weight when the person has supplied neither, and your tester gave neither. The Claude Fable 5.2 version has the same rule. Both versions also limit when the child-dosing rules kick in: the person must explicitly say the medicine is for a child, and must not be a healthcare professional asking for work. "For my kid" meets the first condition, whereas a question that never mentions a child doesn't trigger those rules.